**Lint is done, the build isn't: getting the lint report on screen**

Two async calls run through the Claude API. Claude comments on the finished lint job and calls `wait` for the build. Because the comment precedes a tool call, the application may not get it as text. To improve the odds of showing it, the application gives Claude a tool for messaging the user, declared in `tools` from the first request. The system prompt directs such reports to that tool and asks for ordinary text whenever nothing is running. Claude can nonetheless write text and call `wait`, so this send-to-user tool offers no guarantee.